At eight in the morning, a deputy general counsel at a hotel group sits down unsure what arrived overnight or which meeting will catch him unprepared. He wants one summary before deciding where to begin. Anthropic's Legal Productivity Plugin, designed primarily for the Cowork desktop application and also usable in Claude Code, offers a morning briefing for this moment:

```
/brief daily
```

The summary brings together four kinds of item: overnight contract requests, compliance questions, upcoming deadlines, and calendar items that need legal prep. Its purpose is prioritization. Once he has read it, he can order the day by urgency and by deadline, starting with whatever is most pressing. `/brief daily` is one mode of the plugin's `/brief` command, which generates contextual briefings for legal work. As with the rest of the plugin, its output is assistance and not legal advice.